**`--environment` and `remote.defaultEnvironmentId`**

The Claude Code CLI flag `--environment` names the self-hosted environment on which a new cloud session is created, and it takes precedence over the `remote.defaultEnvironmentId` setting. If the setting holds one environment ID and the flag passes another, Claude Code uses the one from the flag. You need Claude Code v2.1.224 or later to use the flag. Self-hosted environments, which run cloud sessions on a runner image you maintain, are in public beta on Team and Enterprise plans.